Imagine a Model Context Protocol (MCP) 2026-07-28 server that asked for a GitHub username through elicitation (key `github_login`) and for the capital of France through sampling (key `capital_of_france`). The client replies under those same two keys:

```json
{"github_login": {"action": "accept", "content": {"name": "octocat"}}, "capital_of_france": {"role": "assistant", "content": {"type": "text", "text": "The capital of France is Paris."}, "model": "claude-3-sonnet-20240307", "stopReason": "endTurn"}}
```

The elicitation result has `action` and `content`; the sampling result has `role`, `content`, `model` and `stopReason`. This reply object is an `InputResponses` map.